**Q: What goes inside `modelPricing` for Claude Code? We get a flat percentage off, not a price sheet per model.**

A flat discount belongs in the `multiplier` field. `modelPricing` is the managed setting that makes Claude Code report costs at your contracted rates (v2.1.242 or later), and it accepts your terms in two fields:

- `multiplier`: a value under 1 expresses a flat discount, and a value over 1 expresses a markup. Markups work only on Claude Code v2.1.271 or later.
- `overrides`: the per-million-token rates for each model, which suits a contract that does list prices model by model.

You can fill in either field alone or both together. In your case, a `multiplier` below 1 is enough.